A car-wash chain's agent is texting coupon codes through the chain's own tool when a regional manager hits stop. Texts keep going out, and the result that the client later reports seems to vanish.

Both effects are expected in a Claude Managed Agents session (beta, header `managed-agents-2026-04-01`) with async tools, where tool calls run while the agent does other things. The server can close a call that is in progress, for example at an interrupt. Closing it doesn't halt the client's code, and a self-hosted worker can also still run the call. Whatever result the client sends afterward is ignored.

To notice the closure, the client watches the stream for the error result that the server writes. The server writes a `user.custom_tool_result` event when it closes a call, so the client shouldn't assume that it sent every such event itself.